**Q: For changing a workbook that already has formulas and formatting, the excel-demo xlsx skill goes with openpyxl's `load_workbook`, as I understand it. Is that so?**

That's right. To edit an existing file while preserving formulas and formatting, the xlsx skill in the excel-demo of anthropics/claude-agent-sdk-demos opens it with `load_workbook('existing.xlsx')`. It picks a sheet with `wb.active` or `wb['SheetName']`, and loops over `wb.sheetnames` when several sheets are involved. For structural changes, `sheet.insert_rows(2)` inserts a row at position 2, `sheet.delete_cols(3)` deletes column 3, and `wb.create_sheet('NewSheet')` adds a sheet.

```python
from openpyxl import load_workbook

wb = load_workbook('existing.xlsx')
sheet = wb.active

for sheet_name in wb.sheetnames:
    sheet = wb[sheet_name]
    print(f"Sheet: {sheet_name}")

sheet['A1'] = 'New Value'
sheet.insert_rows(2)
sheet.delete_cols(3)

new_sheet = wb.create_sheet('NewSheet')
new_sheet['A1'] = 'Data'

wb.save('modified.xlsx')
```